One row of a pod listing shows something other than `2/2`, although the log search came back as hoped. The developer, who maintains a court-booking server for a chain of tennis clubs, wonders whether that column matters for the connection to Claude Enterprise.

It does. Verifying an MCP tunnel installed with Helm, after its traffic is set up to use the network's forward proxy, has a readiness part as well as a log part. List the tunnel stack's pods:

```bash
kubectl -n mcp-tunnel get pods -l app.kubernetes.io/component=gateway
```

Each pod must show `2/2` under `READY`. The log part requires that the tunnel client's `relay authenticated` lines list the route names and that no `at capacity` line appears. Both parts have to hold, so the odd row means verification hasn't passed. An install with another install name uses it in place of `mcp-tunnel`.